**I thought Claude Code was terminal-only. I mostly live in VS Code, so is it off the table for me?**

It isn't limited to the terminal. Claude Code, Anthropic's product for writing, debugging and shipping code, is available in four forms: a terminal tool, a desktop app, a web interface and a mobile app. It also has integrations for GitHub and for popular IDEs like VS Code and JetBrains, so your editor is one that Anthropic names. Claude Code is the product built for software engineering, while Claude Cowork is the one built for non-coding knowledge work such as research and document creation.